**The message `Switched to <fallback> because <model> is not available`**

A message beginning `Switched to <fallback> because <model> is not available` appears in Claude Code when Amazon Bedrock rejects the session's model as unavailable to your account partway through a session. Claude Code has moved the session to another model, and you can continue working. With a fallback model chain configured, Claude Code switches to your configured fallback instead. The switch isn't universal: without a chain, some requests fail, for example when the session is on a pinned model.